**Q: My plugin's later settings depend on the earlier ones. How would an experienced author structure that in one command?**

The plugin-dev plugin's command-development skill calls this pattern Build Configuration Incrementally in its interactive-commands reference. The example Claude Code slash command declares `allowed-tools: AskUserQuestion, Write, Read`, where AskUserQuestion is the tool that puts questions to the user, and it runs in four phases:

1. **Core Settings:** ask for the core settings and save them to `.claude/config-partial.yml`.
2. **Review Core Settings:** show them to the user and explain which further settings each choice requires, in the form "[Setting A] (because you chose [X])".
3. **Detailed Settings:** ask questions based on the Phase 1 answers and merge the results with the core settings.
4. **Final Review:** present the complete configuration for confirmation.